"Limit of 10 tunnels reached" is the message that claude.ai shows when a Claude Enterprise organization hits its maximum number of MCP tunnels. The maximum is 10 per organization. Every tunnel that isn't archived counts toward it, and that includes each research preview tunnel in claude.ai. Archived tunnels are left out of the count.